`/fill-form` is a slash command that comes with the PDF Viewer plugin for Claude. Its job, in the words of the Claude marketplace listing, is to "Fill PDF form fields interactively with live visual feedback". It is the plugin's command for forms, and it sits alongside three other commands in the same plugin: `/annotate`, `/open` and `/sign`.